**One crashed worker does not end the workflow**

If a single subagent raises an exception during a parallel fan-out in Anthropic's orchestration-mode example (Claude API, Python SDK), the overall run is not terminated. A subagent here is a nested agent loop handling one subtask, and its failure is converted into text: an error string stands where its findings would have been. This failure isolation comes from an `except Exception` clause around each dispatch, placed in the `run_one` helper within `run_workflow`.